**Warning Claude about a generated file from a hook**

Suppose a Claude Code hook running on `PostToolUse`, after a tool call, should let Claude know that a file is generated and that the real edit belongs elsewhere. The hook prints JSON like this:

```json
{"hookSpecificOutput": {"hookEventName": "PostToolUse", "additionalContext": "This file is generated. Edit src/schema.ts and run `bun generate` instead."}}
```

The message isn't a top-level key. It's nested in `hookSpecificOutput`, paired with the event name in `hookEventName`, under the key `additionalContext`.